Ingrid administers a shared Linux workstation at an architecture office. She wants to run a colleague's Rust chatbot there, but she prefers setting credentials in her shell session over leaving a key file in the project folder. She asks whether the program insists on the file.

The chatbot follows the Rust version of the Model Context Protocol (MCP) tutorial "Build an MCP client" (docs version 2026-07-28), and that client accepts either arrangement. It loads `.env` when that file exists. Exporting `ANTHROPIC_API_KEY` in the shell works as well:

```bash
export ANTHROPIC_API_KEY=your-api-key-goes-here
```

Ingrid can therefore skip creating `.env`. Her colleague, who does use the file, should list `.env` in `.gitignore`. In both cases the value is an Anthropic API key from the Claude Console and has to be kept secure.